**Automatic Join + Recording Pattern**

The Automatic Join + Recording Pattern in the Zoom plugin's meeting-bots guide is the chain of plugin skills to use when a user asks for a bot that automatically joins and records a Zoom meeting. OBF and ZAK are tokens used for joining, and PCM/YUV is the raw audio and video data. The last stage is optional.

```text
zoom-rest-api
  -> fetch meeting metadata
  -> mint OBF/ZAK token
meeting-sdk/linux
  -> join as visible participant
  -> StartRawRecording()
  -> subscribe audio/video delegates
  -> write PCM/YUV or send to downstream pipeline
optional zoom-webhooks + zoom-rest-api
  -> receive recording.completed
  -> download Zoom-managed cloud recording assets
```